**Grip Security and the Claude Compliance API**

Grip Security integrates with Anthropic's Claude Compliance API to deliver three things for Claude: SSPM (SaaS security posture management) checks, remediation, and AI agent visibility. The Compliance API lets security and compliance platforms monitor Claude activity, and it is available to Claude Enterprise plans and Claude Platform customers. A Grip Security setup guide explains how to connect the integration.